Viewing dispositions in Zoom Contact Center works at two levels: individual dispositions, through Get a disposition and List dispositions, and disposition sets, through Get a disposition set and List disposition sets. The Zoom plugin for Claude in anthropics/knowledge-work-plugins lists all four APIs under one classic OAuth scope for disposition information, `contact_center_disposition:read:admin`.